Looking for comments or past edits in an exported Claude Enterprise document? They will be missing if the export is a Claude Docs download from the Compliance API, and so will any files uploaded to the document. The archive is a ZIP of Word (.docx) files, matched one to one with the tabs that contain text. That format belongs to the beta Claude Docs download, which is requested on the code artifact content path with `multi_file_format=zip`.